**Q: I count outgoing Claude requests with a small metrics middleware. After adding refusal fallback, the retries aren't being counted. How do I fix that?**

A: Register your metrics middleware after the client-side refusal fallback middleware (beta). A retry passes through only the middleware registered after the fallback one, so anything registered before it never sees the retries. Your counter is most likely sitting earlier in the order.

While you're rearranging, keep one more placement rule. Register the fallback middleware on the client, so that it gets the request before a cloud platform's client rewrites it. A workable order is the fallback middleware first, on the client, followed by whatever must observe each attempt, such as your request counter.